A PDF form may or may not have fillable fields, and the two cases call for separate instructions. An Agent Skill on Claude Platform can let a bundled script settle which set applies. In Anthropic's PDF form example, Claude begins with `python scripts/check_fillable_fields <file.pdf>`, executed from the directory that holds the instruction file. The outcome sends Claude to the part titled "Fillable fields" or to the part titled "Non-fillable fields". The instruction file that sets up this branch is `pdf/forms.md`.